**Q: A colleague who was never added to my Claude Security scan project deleted one of its knowledge documents. I thought only the owner and members could. How do I see what allowed it?**

Other routes exist. In the Claude Compliance API (`GET /v1/compliance/activities`), the `access_via` field on `claude_security_knowledge_document_deleted` says how the actor was authorized:

- "owner": the scan project's owner.
- "member": an individually added member.
- "organization_share": the project is shared with the actor's organization.
- "organization_admin": an administrator of the organization's security scanning.
- "organization_capability": one of the organization's all-projects capabilities, such as "Manage all projects", which apply to every project in their workspace.

The value can also be "unspecified" or null, and the field is absent when no project relationship was involved.